A user's CRM, email, and calendar stay untouched when account and signal data flow into Claude through this healthcare sales intelligence connector, and nothing gets written back to the product that supplied the data. Information moves in one direction only, from that product into Claude. These statements come from the Claude marketplace listing for Revealed, which labels its connector read-only.